Between the moment a request leaves a user's client and the moment the model runs, Anthropic can pause and ask a Claude Enterprise organization's own HTTPS service for a decision. That service, called the AI security server, replies `allow` or `deny` within a verdict timeout of 5 seconds by default. The same real-time decision applies to files that the beta file checks cover. This inline mechanism is Inference hooks, and it applies to governed requests: the inference requests behind a conversation or session.